**Adding a connector with Tunnel OAuth configuration**

*I'm the Owner of our Claude Enterprise organization. Our engineer sent me OAuth values for an MCP server behind our tunnel. Where do I enter them?*

Remove any existing connector for that server first, then work in claude.ai:

1. Open **Organization settings > Connectors**, click **Add** or **Add connector**, and pick the custom connector option. Select **Web** if asked for a type.
2. Enter the connector URL (the MCP server's tunnel hostname followed by its path), check or enter the name, and choose the authentication settings.
3. Open **Advanced** if the dialog has it. With OAuth as the **Sign-in method**, turn on **Tunnel OAuth configuration** under **OAuth client**.
4. Enter the values and any client ID, then click **Add**.